A technical founder with too little time hands off a bug fix and faces the usual doubt afterward: does the fix really work in the app, or must he open it and test everything himself? Scott Wu, CEO of Cognition, described in a Q&A with Anthropic how Devin, Cognition's AI software engineer, answers that. After fixing a bug, Wu said, Devin will send the PR (pull request, the proposed code change) along with a screen video recording showing that it clicked through to make sure the fix works. Wu tied this to the idea behind Devin: getting the human to a point of operating on higher-level decisions and trade-offs, without having to think about every little detail in the code.